A hobbyist wrote a class that tracks only the status of a Zoom meeting, and the compiler rejected it with "invalid new-expression of abstract class type". The Zoom plugin's Meeting SDK Linux reference (anthropics/knowledge-work-plugins) explains that SDK event listener interfaces have many pure virtual methods, and all of them must be implemented, even with empty bodies. Its own `MeetingServiceEventListener`, which implements `IMeetingServiceEvent`, handles `onMeetingStatusChanged` and also overrides four more methods that do nothing:

```cpp
void onMeetingStatisticsWarningNotification(StatisticsWarningType type) override {}
void onMeetingParameterNotification(const MeetingParameter* param) override {}
void onSuspendParticipantsActivities() override {}
void onAICompanionActiveChangeNotice(bool isActive) override {}
```

The hobbyist adds these empty overrides to his class. Because specific methods may vary by SDK version and reference samples may have outdated names, he also checks the header `meeting_service_interface.h` for the complete interface definition.